# Decision guide: which Claude Managed Agents previews to request

Claude Managed Agents (beta, header `managed-agents-2026-04-01`) can send event deltas, which are live previews of events still in progress. These questions settle whether and how to use them.

**Does someone watch the reply as it is written?** If not, leave previews off. The default stream delivers response text as buffered `agent.message` events, each sent once its model request completes. If a person is waiting on the text, request `agent.message` through the `event_deltas[]` query parameter and render fragments as they arrive. The choice is made separately for each stream connection.

**Is a "thinking" indicator wanted?** Request `agent.thinking`, the only other accepted value. It yields a lone `event_start` marking the beginning of a thinking block, with no `event_delta` events behind it. The buffered `agent.thinking` event that ends the preview signals progress and contains no thinking content, so this option can drive an indicator but cannot display reasoning text.

**Helper or manual accumulation?** Each text fragment carries an `index` for the content block it extends. Every SDK with event delta support ships an accumulator helper that tracks `index` (`Index` in C# and Go). Choose the manual pattern when custom bookkeeping is needed. It works in any language: keep preview text in a temporary map keyed by `(event_id, index)`, regard the buffered event as the record, and reconcile the two for each model request.

**What are the retention terms?** Managed Agents, event deltas included, is not eligible for zero data retention (ZDR), apart from self-hosted Managed Agents under Legacy ZDR. A session is a stateful resource, and its transcript stays until you delete it.